`slack_channel_id` is a claim in the Claude Tag identity token that is present only when Claude is acting in one Slack channel. A token issued for a workspace-wide request carries no such claim. In the Claude Tag gateway sample (anthropics/claude-tag-wif-gateway-sample), the optional `channel_principals` mapping is keyed on this claim, so a workspace-wide token matches none of its entries.